**I want to load-test before launch, billing a friendly customer. Anything that could stall us mid-month?**

Yes, the cap that applies before launch. In Claude Platform OAuth linked billing (beta), where Claude API requests are charged to a customer's linked organization, a spend cap can't go above $50 USD while your app isn't live.

Normally a customer's Admin or Billing user can respond to 402 `linked_organization_spend_limit_reached` by raising the cap for your app under Linked platforms in the Claude Console. At $50 USD on an app that isn't live, there's no room left to raise it. The refusal then lasts until the next month begins, measured in UTC, and resending the request doesn't help. Size the test with that ceiling in mind.